**Switching on an MCP channel from application code**

Mei builds an operations console that connects an agent to several tool servers. She wants the console itself to look at what each server reports it can do and to activate a server's channel when an operator clicks a toggle. So far she has tracked server abilities in a hand-kept list.

Version 0.2.84 of the Claude Agent SDK for TypeScript added two pieces for SDK-driven MCP channel activation, meaning that the application's own code turns a channel on. MCP is the Model Context Protocol, the open standard those servers use. The first piece is a `capabilities` field on `McpServerStatus`, the type describing a server's status. The second is the `enableChannel()` method.

Mei can read `capabilities` from each server's status in place of her list and call `enableChannel()` from the toggle.